**Get Bundle (Claude Tag API, beta)**

Get Bundle is the beta Claude Tag API endpoint that fetches a single Bundle, the object that an organization attaches to Slack channels or workspaces to give Claude instructions and access.

```
GET /v1/organizations/claude_tag/bundles/{bundle_id}
```

The response leaves out what the Bundle grants. Four other endpoints cover that: Get Bundle Plugins returns its Plugins, Get Bundle Repositories returns its repositories, List Bundle Credentials returns its credentials without any secret, and List Bundle Domains returns its domains.